Priya runs a sales team and keeps being the bottleneck. Before every pipeline review, account executives message her asking what a prospect said on last week's call, and she ends up pasting notes from Gong into team channels by hand. She wants Claude to answer those questions where the team already talks.

Claude Tag's Gong connector fits this. Once Gong is connected, Claude can pull call summaries and deal context in any channel where the connector is on, so a rep can ask Claude in the channel instead of waiting for Priya. This is one of Claude Tag's go-to-market use cases. An admin adds the connector under **Organization settings > Claude Tag > Claude's connectors** and pairs it with the Gong plugin from Anthropic's plugin marketplace so Claude knows how to call Gong's API.